# Code review: summarizing desktop extension activities in Python

This Python function receives one parsed activity from the `data` array returned by the Compliance API's `GET /v1/compliance/activities`.

```python
def summarize(activity):
    if activity.get("type") == "desktop_extension_allowlisted":
        first = activity["attestations"][0]
        return f"verified legal text {first['content_hash']}"
    if activity.get("type") == "desktop_extension_uploaded":
        return f"upload of {activity['extension_id']}"
```

**1. The index can fail.** On `desktop_extension_allowlisted`, `attestations` lists the legal attestations given with the change. The field is optional, and the array is empty when the request carried none. Loop over it instead of taking element zero.

**2. "Verified" is the wrong word.** `content_hash` is a digest of the legal text that was accepted, and it identifies that text's version. The value is whatever the actor's client reported; it is not checked against a known document.

**3. The attestation's `type` is dropped.** Each entry has one, for example "safe_for_phi", which stands for acceptance of the HIPAA notice shown for the change.

**4. Version uploads are missed.** `desktop_extension_uploaded` covers an upload made globally by an admin or org-scoped by an org owner. A new version of an existing org-owned extension arrives as `desktop_extension_version_uploaded`. Both carry `extension_id`, `version` and an optional `attestations` array. On the first type, `version` is the string from the manifest.

Revised:

```python
def summarize(activity):
    kind = activity.get("type")
    if kind == "desktop_extension_allowlisted":
        items = activity.get("attestations") or []
        notes = [
            f"{a['type']} (client-reported hash {a['content_hash']})"
            for a in items
        ]
        return f"allowlisted {activity['extension_id']}: {notes or 'no attestations'}"
    if kind in ("desktop_extension_uploaded",
                "desktop_extension_version_uploaded"):
        return f"{kind}: {activity['extension_id']} {activity['version']}"
```